April 2023 was the month in which Amazon Bedrock, a fully managed service giving API access to foundation models, launched. Among the first foundation models that Amazon Web Services (AWS) customers could use on it at launch were two from Anthropic, Claude 1.3 and Claude Instant. Claude 2 came to Amazon Bedrock later, with Anthropic announcing its availability on August 23, 2023.